The Claude SDK tool runner (beta) automates the tool-calling loop, yet it is not a black box. On each iteration it yields the assistant message before the tools run, and your code can intervene. Many control needs are therefore covered without hand-writing the loop. The hooks that allow this are helper features of the SDK, not separate parameters of the Claude API.